`permissions.allow` is a Claude Code setting that lists the tool uses approved without asking. Its value is an array of permission rule strings, and it can go in any settings file (user, project, local or managed). This example lets Claude Code read `.zshrc` with no prompt:

```json
{
  "permissions": {
    "allow": ["Read(~/.zshrc)"]
  }
}
```

One condition applies to projects: `allow` rules in a project's `.claude/settings.json` take effect only after the user accepts the workspace trust dialog for that folder.